How does a terminal tool that writes commit messages show Claude's wording bit by bit? Its Java developer already has live events coming in, but they are event objects, and only the words should reach the console.

With the Anthropic Java SDK, three chained calls on the event stream from `createStreaming` narrow the events down to text:

```java
try (StreamResponse<RawMessageStreamEvent> streamResponse = client.messages().createStreaming(params)) {
    streamResponse.stream()
        .flatMap(event -> event.contentBlockDelta().stream())
        .flatMap(deltaEvent -> deltaEvent.delta().text().stream())
        .forEach(textDelta -> System.out.print(textDelta.text()));
}
```

The first `flatMap` selects content block delta events, which carry incremental pieces of content. The second picks out the deltas that hold text. The `forEach` then prints each fragment as it arrives. This chain is for display. If the tool also needs the finished message, a `MessageAccumulator` fed with `.peek(accumulator::accumulate)` builds it, so the fragments are never joined by hand.